Priyanka runs IT for a landscape architecture firm where staff already sign in to their design and payroll tools with one company login from Okta. She wants Claude to work the same way instead of everyone keeping a separate sign-in. Claude supports single sign-on (SSO) with Okta as the identity provider, the service that confirms who a user is. The setup applies to Team plans, Enterprise plans, and Console organizations.

Her firm uses a Team plan, so it qualifies. Its two developers also have a Console organization, and there an extra condition applies: a Console organization must have a parent organization before Okta SSO can be configured. The Help Center article "Important considerations before enabling SSO" covers those parent organization requirements.